A community manager's bot forwards forum posts to an agent for summarizing. Some posts contain `@` handles that look like file mentions, and others begin with a slash, so Claude Code treats them as commands. The developer has been escaping those characters by hand. The TypeScript Agent SDK has a field for this: `client_composed` on `SDKUserMessage`.

```typescript
const message: SDKUserMessage = {
  type: "user",
  message: { role: "user", content: forumPost },
  parent_tool_use_id: null,
  client_composed: true,
};
```

With `client_composed: true`, Claude Code delivers the text as written. It doesn't expand `@path` mentions, and it doesn't run text that starts with `/` as a command. While the `verbatimPrompts` option is on, the SDK sets the field on every message, so the bot need not add it each time. The field requires TypeScript Agent SDK v0.3.280 or later and Claude Code v2.1.248 or later.